A museum-membership CRM is adding two features: donor-history briefings on Claude Opus 5.6 and quick event replies on Claude Sonnet 5.6. The developer has no data yet on how hard either model should work and wants a sensible first value.

For both models the recommended start for the effort parameter is `medium`, which is also their default. Set it explicitly anyway, then test other levels on your own tasks. In the Python SDK, each Messages API call includes:

```python
output_config={"effort": "medium"}
```

Test results guide the next move on Claude Opus 5.6. Where briefings stay just as good at `low`, use `low`. Where a higher level improves them enough to be worth the added cost, use the higher level.